A robotics lab's engineer kicks off work on her computer, then steers the session from her phone on the train. The lab's device report lists those requests as terminal traffic, and overnight scheduled runs have no device at all.

Both results are expected from `source.client` in Inference hooks, which only Claude Enterprise organizations can use. When a user controls a session on their computer from a phone, the value can be the computer's, such as `"cli"`. It can be `null` or absent for any app, a mobile app included, and for connection tests, scripts, and scheduled runs, so the AI security server needs a default policy for that case. New values might appear and should be treated as `null`:

```python
KNOWN = {"mobile", "desktop", "web", "cli", "ide"}
client = frame["source"].get("client")
if client not in KNOWN:
    client = None  # default policy applies
```